On a museum's information kiosk, visitors should see Claude's description of an exhibit appear word by word. The Rust developer behind the kiosk is receiving events from the live response and needs a way to get just the displayable words out of them.

The Claude API Rust SDK provides `text_delta()` on each stream event. A text delta is a new piece of generated text. The method returns an `Option` that holds the text when the event is a text delta, so `if let` both checks the event and unwraps the text:

```rust
let mut stream = client.messages().create_stream(params).accumulate().await?;
while let Some(event) = stream.try_next().await? {
    if let Some(text) = event.text_delta() {
        print!("{text}");
    }
}
```

Events that carry no text delta skip the `if let` block, and only the exhibit description goes to the display.